The first lines of the agent's reply keep going missing in a code-review bot written in Java. The bot sends a review request to a Claude Managed Agents session, does some logging, and only then starts listening for output.

The order of those two steps causes the gap. A Managed Agents event stream delivers only events that occur after it opens, so anything the agent emits between sending and listening never arrives on that stream. With the Anthropic Java SDK, whose Managed Agents calls are under `client.beta()`, open the stream first and send the user message inside the try block:

```java
try (var stream = client.beta().sessions().events().streamStreaming(session.id())) {
    client.beta().sessions().events().send(session.id(), EventSendParams.builder()
        .addEvent(BetaManagedAgentsUserMessageEventParams.builder()
            .addTextContent("Review the auth module")
            .build())
        .build());

    // read events from stream here
}
```

Because the listener exists before the message goes out, the events that the message triggers fall inside the stream's window.